# Briefing: Settlement Talks and Protected Communications in `/demand-received`

**Subject.** The `/demand-received` skill belongs to the litigation-legal plugin in Anthropic's claude-for-legal repository. For each inbound demand letter it has Claude present 3-4 options with tradeoffs and recommend one for specific reasons. The defined set is A (substantive response), B (holding letter), C (settlement response) and D (ignore + preserve). This briefing covers the points that bear on settlement.

**The incoming letter.** The triage template sorts the demand's settlement-communication framing into one of four values: labeled, substantively, neither or ambiguous. It notes that protection turns on conduct and context, not on the label, and it flags the entry `[SME VERIFY]` so that it is checked against the forum's applicable rule.

**The outgoing reply.** Option C suits a company that finds early resolution cheaper than litigation and is willing to discuss without admitting. The same substance-over-label point applies to the company's own letter. The applicable rule, FRE 408 or the state equivalent, has to be researched, and the response must be built so that its substance qualifies as a compromise discussion. The skill also warns against waiving claims. The handoff is `/demand-intake` with this setting:

```
type: settlement-response
```

**The internal triage.** The template warns that its first-pass merit read and response posture are attorney-client and/or work-product material. Sharing it with the counterparty is one listed way to risk waiver over both the document and its reasoning. The other two are forwarding it unmarked to the business lead and attaching it unscrubbed to an insurance tender. Any distribution beyond the privilege circle can have that effect.